Startup fails on the rolled-back server for a car-wash chain's membership agents. The operator had just removed two hostnames from the allowed lists, and another setting still mentions them. Adding the hostnames back looks like the quickest repair.

Don't add them back yet. When self-hosted Claude Managed Agents is rolled back with workload authorization grants in use (the beta feature that gets an OAuth access token per agent), the hosts of `wag` credentials and authorization servers are kept out of the old release's `mcp` lists and `CMA_MCP__ALLOWED_HOSTNAMES` on purpose.

The fix goes the other way. Find the setting that still lists those hosts and remove them there too. If removing a host leaves an entry with nothing in it, remove the emptied entry as well. On a release with grants, what was removed goes back only as the last rollback step.